An admin panel that edits agents in Claude Managed Agents (beta, header `anthropic-beta: managed-agents-2026-04-01`) may want a save to fail when it was prepared against the wrong version of the agent. The failure it should handle is a 409, meaning the version number sent with the save did not match. To get that protection, the panel sends a number of at least 1 in the optional `version` field of UpdateAgent, `POST /v1/agents/{agent_id}`. Supplying the field is what switches on this optimistic concurrency check; saves without it go through as last-write-wins updates.